When one person in a meeting changes something in a Zoom App and everyone else should see that change as it happens, the app needs state that is shared live among all participants. The Zoom plugin for Claude sums up this experience in its `zoom-apps-sdk` skill with the phrase "like Google Docs for Zoom Apps". The Zoom Apps feature that delivers it is called Collaborate mode.